**Q: Say I've picked Orion as book of record, then halfway through I mention an Addepar figure. Does the rebalance review start mixing the two?**

It shouldn't. In Anthropic's Claude for Financial Advisors plugin, the portfolio-rebalance-review skill keeps its routing check running for the whole review, not just once at the start. If you bring up another system mid-review, Claude is told to ask before pulling from it.

The skill also covers the case where a second system's figures get pulled anyway. If they disagree with the routed system (the book of record you chose) on a material fact, such as a balance or a drift percentage, Claude must raise that as a blocking question for you rather than leave it as a note in the output.